Tagging projects through the Claude API involves three things: an organization's tag keys, the list of values that belongs to each key, and the tags set on an individual project. Endpoints for reading keys, listing and adding values, and reading or changing a project's tags all share the path prefix `/v1/organizations/apps`. They are documented together in the Claude API's beta organization reference, on the page titled Apps (platform.claude.com/docs/en/api/beta/organization/apps).

```
GET  /v1/organizations/apps/project_tag_keys
GET  /v1/organizations/apps/project_tag_keys/{project_tag_key_id}
GET  /v1/organizations/apps/project_tag_keys/{project_tag_key_id}/values
POST /v1/organizations/apps/project_tag_keys/{project_tag_key_id}/values
GET  /v1/organizations/apps/projects/{claude_project_id}/tags
POST /v1/organizations/apps/projects/{claude_project_id}/tags
```